Turns that run at a different effort after a conversation was summarized may have lost a level that an earlier message had set. Once that message is folded into the summary, effort falls back to the top-level `output_config.effort` of the request, or to the model's default where that field is absent. The fallback lasts until some later message specifies a level. This is how per-message effort behaves under on-demand compaction, the Claude API beta `compact-2026-09-04` that returns a `compaction` block in place of older messages.